Before a review meeting, a backend engineer wants the part of her diagram that receives web requests to look different from the browser-side boxes above it. Her application has Express routes, some middleware and a handful of request handlers.

All three belong to one group in the code-map template of Anthropic's Playground plugin, a guide for building interactive architecture diagrams as single HTML files. The template's light-theme palette names that group the Server/API layer and describes it as "Express routes, middleware, handlers". Its node fill, the background of each component's rounded rectangle, is #fef3c7 (amber-100).

She sets the `color` field of every route, middleware and handler node to `'#fef3c7'`. Client/UI nodes use #dbeafe (blue-100), so the amber band of server components stands apart from the blue band of React components, hooks and pages.